Each `tool_reference` name in a `url_sources` filter, the setting that limits where the Claude API's web fetch tool may take URLs from, has to match a tool in the request's `tools` array. The kind of tool matters as well. A `client_tool_results` filter names client tools, and a `server_tool_results` filter names a server tool, either `web_search` or `web_fetch`. Without a match, the request fails with an error. The following is valid only when `web_search` is also in `tools`:

```json
"url_sources": {
  "server_tool_results": {
    "type": "only",
    "tools": [{ "type": "tool_reference", "name": "web_search" }]
  }
}
```